**Q: I need Claude to see "3 steps left in your budget" for just the current step of a tool loop. Stale counts would confuse things, but removing them kills my cache. Way out?**

Use a turn-scoped system message. Deleting an injected reminder edits the history, and the Claude API prompt cache misses from that point. With `clear_at`, the message renders for one turn and then clears without being removed:

```json
{"role": "system", "content": "3 steps left in your budget.", "clear_at": "next_user_message"}
```

The field needs the beta `mid-conversation-system-clear-at-2026-08-21` and is available on the same models and platforms as mid-conversation system messages, which excludes Claude Sonnet 5. Append a new copy each step and never delete old ones. Claude Sonnet 5.5 can ignore reminders sent after every tool result, so don't send them that often there.